`/privacy-legal:pia-generation` and `/privacy-legal:dsar-response` are two commands in the privacy-legal plugin of Anthropic's claude-for-legal repository. The first generates a privacy impact assessment (PIA) in the team's house format, covering structured intake, risk analysis, regulatory classification and a recommendation. The second walks through a data subject access request (DSAR) in four steps: verify, locate, assess exemptions, and draft the response letter.

```
/privacy-legal:pia-generation
/privacy-legal:dsar-response
```